**Q: Terse one: full list of the commands called out as new in Claude's `computer_20250124` tool, and what I had to send to use it?**

Six new command options were named when Anthropic released `computer_20250124`, the updated computer use tool, on February 24, 2025:

- Mouse commands: `left_mouse_down`, `left_mouse_up` and `triple_click`
- Others: `scroll`, `hold_key` and `wait`

The announcement described the new options as including these six, so read them as the named additions and not as the tool's whole command set. Using the tool required the beta header `computer-use-2025-01-24`. The bash and text editor versions released that day, `bash_20250124` and `text_editor_20250124`, needed no such header.